**Q: My Claude Managed Agents agent called a custom tool, and my Ruby code ran it. How does the output get back to the session? Is it `tool_use_id` like confirmations?**

It uses a different event and a different field. Send `user.custom_tool_result`, and set `custom_tool_use_id` to the id of the `agent.custom_tool_use` event that requested the tool. The output goes in `content` as a text block:

```ruby
client.beta.sessions.events.send_(
  session.id,
  events: [{
    type: "user.custom_tool_result",
    custom_tool_use_id: "sevt_abc123",
    content: [{type: "text", text: "All 42 tests passed."}]
  }]
)
```

Replace `"sevt_abc123"` with the real event id. Before running any custom tool, inspect that event's `evaluated_permission`: an `ask` needs confirmation first, and a `deny` gets neither a run nor an answer.